Someone building a parking-garage incident summarizer has `kubectl` access to an on-premise cluster and needs two things for Anthropic: the address that signs the pods' tokens and the keys that verify them. Both feed the federation issuer, the Claude Platform resource that represents the cluster in Workload Identity Federation (WIF).

The cluster's discovery document gives the value for `issuer_url`:

```bash
kubectl get --raw /.well-known/openid-configuration | jq -r .issuer
```

For `inline` mode, where keys are pasted rather than fetched by Anthropic, run this from inside the cluster:

```bash
kubectl get --raw /openid/v1/jwks
```

The output arrives wrapped as `{"keys": [...]}`. Drop that outer object and register only what the array contains:

```json
"jwks": {
  "type": "inline",
  "keys": [{ "kty": "RSA", "kid": "...", "n": "...", "e": "AQAB" }]
}
```